Developers who want code review to happen earlier in their work, an approach called shift-left review, can find a plugin aimed at this in the Claude plugin marketplace. According to its listing, the plugin puts that kind of review directly inside the Claude Code workflow, and it gives the coding agent access to its maker's codebase intelligence, coding standards, and code review. The plugin is named Qodo, and the capabilities it supplies are Qodo's own.